**Will Google list my shared Claude chat in its results?**

I've done some SEO work, so I'm curious: when I share a Claude chat by public link, does the page tell crawlers anything, or is it fair game for indexing?

It does tell them. Each shared Claude chat page includes a "noindex" instruction, the standard signal asking Google and other search engines to keep a page out of search results. The major search engines respect it. The limit is that Anthropic can't guarantee every crawler on the internet will obey noindex. This concerns public links, which are available on Free, Pro, Max, and Ultra plans and can be opened by anyone who has the link.